Nursing a sprained wrist, Oluwaseun would rather speak to his terminal assistant than type. He also wants to list the other agents that his session can see. He is authenticated with an Anthropic API key, and neither command he read about is working for him.

Each of these Claude Code commands has its own condition. `/voice` requires a claude.ai account, so he has to sign in with one; voice dictation isn't reachable with an Anthropic Console API key or from a third-party provider. `/list-agents`, which also answers to the alias `/peers`, is available only in sessions where cross-session messaging is enabled. Typing `/peers` won't get around that, since it is the same command. Cross-session messaging is offered on the Anthropic Console for the same machine, and on macOS and Linux it needs Claude Code v2.1.224 or later.